The public Claude Code linux-x64 release binary includes the `gateway` subcommand, and the Claude Gateway Terraform (Cloud Run) example in anthropics/claude-code builds its image from it. The user reads the version from `/latest` and downloads the binary, which the Dockerfile picks up at `gcp/claude`:

```bash
BASE="https://downloads.claude.ai/claude-code-releases"
VERSION="$(curl -fsSL --proto '=https' "${BASE}/latest")"
curl -fL --proto '=https' --proto-redir '=https' -o ../claude \
  "${BASE}/${VERSION}/linux-x64/claude"
```

Its sha256 is then checked against that release's `manifest.json`, and the file is deleted on a mismatch. Section 3 of `../setup.sh` automates this same download and verification.